**What a launch review looks like without a house format**

A team that has specified no house format still gets a structured memo. Below the work-product header sit the feature name, review date, launch date, reviewer, PRD link and, if connected, ticket link. The body runs from Bottom line through Findings by category (skipped categories last), Action items, Escalations and Notes for next time (patterns that should update the calibration table) to Citation check. Action items use this table:

```markdown
| # | Item | Owner | Due | Blocking? |
|---|---|---|---|---|
| 1 | [specific] | [PM/eng/legal] | [date] | Yes/No |
```

This layout is the fallback template of the launch-review skill in the product-legal plugin of Anthropic's claude-for-legal GitHub repository.